A grant-writing assistant starts each session with a short brief and ends it carrying dozens of pages of drafts. Its developer ran one trial with a few breaks near the start, saw the short and long cache lifetimes cost the same, and nearly called the question settled.

Under the Claude API's 5-minute prompt cache, a long pause means writing the cached prefix (the repeated start of the request) again, so the cost depends on how large that prefix is at that moment. Anthropic saw this with 5% of turns paused in its triage job. The 5-minute and 1-hour settings tied on Claude Sonnet 5 because that draw's pauses fell on small prefixes, and they nearly tied on Claude Opus 5.5.

The developer should log context size at each real pause and repeat the trial with breaks late in the session, where the prefix is large.